**Which operations exist for Claude Tag bundles?**

*I'm mapping out a wrapper around Claude Tag bundles in the Anthropic Python SDK and planned on full create, read, update and delete coverage. Is everything there?*

Everything except delete: the SDK lists no delete method for bundles. The beta resource `client.beta.organization.claude_tag.bundles` has four methods:

```python
bundles = client.beta.organization.claude_tag.bundles
bundle = bundles.create(**params)
bundle = bundles.retrieve(bundle_id)
bundle = bundles.update(bundle_id, **params)
page = bundles.list(**params)
```

On /v1/organizations/claude_tag/bundles, `create` sends POST and `list` sends GET. On /v1/organizations/claude_tag/bundles/{bundle_id}, `retrieve` sends GET and `update` sends POST. You get a `BetaClaudeTagBundle` from `create`, `retrieve` and `update`, and a `SyncPageCursor[BetaClaudeTagBundle]` from `list`. Bundles are identified by `bundle_id`, which is the only argument that `retrieve` takes.